Worried that a conversation vanishes once the agent goes quiet, the developer of a recipe-scaling app for bakeries wrote a job that hurries to copy every transcript the moment a task finishes.

With Claude Managed Agents (in beta, header `managed-agents-2026-04-01`), the rush is unnecessary. A session is a stateful resource, and its transcript persists until you delete it. Copying doesn't need to race the end of a task. Removing a transcript is a step the developer takes, and deleting a session produces a `session.deleted` event.

The same persistence matters for retention terms. Claude Managed Agents is not eligible for zero data retention (ZDR). There is one exception, which is self-hosted Managed Agents under Legacy ZDR. Outside that case, the bakery app should treat its transcripts as stored until it deletes them.